**Bringing our own encryption key to Claude: does the Admin API flow differ between AWS and Google Cloud?**

The path is identical and the steps differ a little. Customer-managed encryption keys (CMEK) live under the external key endpoints at `/v1/organizations/external_keys` on both platforms.

On Claude Platform on AWS, the operations are register, get, list, update and delete. The key is validated when you attach it to a workspace.

On Claude Models on Google Cloud (Anthropic managed), the operations are create, get, list, update and delete. To verify a key and attach it, follow the procedure for setting up CMEK with Google Cloud KMS.

Either way, call the platform's base URL with the platform's credentials.